Before writing any code, the platform lead at a meal-kit delivery company asks her developer two questions: can a script put budget labels on the company's claude.ai projects, and is that capability finished or still in preview?

The fit on Claude Platform is the project tag endpoints. They work with project tags, the labels attached to claude.ai projects, and they identify each project by its claude.ai project ID. The endpoints are a beta feature, and their beta header is:

```
ce-project-tags-2026-10-09
```

The developer uses that exact value as the beta header on the script's project tag requests and reports the feature as beta. The script also needs an Admin API key and the IDs of the projects to label. For many IDs at once, the sources are the spend CSV export in claude.ai, the Claude Enterprise Analytics API, and the Compliance API.